**Q: Our office keeps receiving big files where several different documents are lumped together, and nobody enjoys pulling them apart by hand. A colleague said the Extend plugin for Claude can separate them and tell what kind of document each one is. Is that true?**

Your colleague's description matches what Extend's Claude marketplace listing claims. The listing says the plugin can break bundles into separate documents and can identify document types. These correspond to two of the four actions in its summary, splitting and classifying, which sit alongside parsing and extracting. The listing adds a third capability in the same sentence: the plugin can fill PDF forms. Extend presents all of these as tasks you carry out from chat.